Deepak, a QA engineer, asks Claude to fill in a form on a vendor's website from Claude Desktop's Code tab, and the typing step is blocked. He is surprised, because he never set the session's permission mode to Auto.

When auto mode is available for a session, its safety classifiers review Claude's write actions on external pages in the Browser pane, such as typing. The review applies in every permission mode, though Claude Code v2.1.345 or later can skip it in Bypass permissions mode. A flagged action is blocked, or needs your approval after repeated blocks.

Availability is what counts. Auto mode requires Claude Opus 4.6 or later, Sonnet 4.6 or later, Haiku 5.5, or a Fable model, and administrators can turn it off with the `disableAutoMode` managed setting. Deepak can type in the pane himself, or decide on the approval request if repeated blocks produce one.